`toolSearchEnabled`, set to `false`, turns off Claude Code's tool search and other experimental betas in third-party (3P) deployments of Claude Desktop. The setting mattered after v19.56994.1 (2026-12-22), which turned those betas on for Amazon Bedrock and Vertex AI when the base URL points at Amazon's or Google's own host, such as a VPC endpoint. That matched the behavior without a base URL. On Bedrock, the change also shortened long pauses.